**Which Hermoso skill handles launching a paid creator campaign, and what does setup involve?**

Use `run-creator-campaign`, one of three skills in the Hermoso Creators & Affiliates plugin listed on the Claude marketplace. It sets up and runs a Hermoso creator campaign, an arrangement in which the brand pays creators for posts about it. Setup includes writing the brief and picking the payout model, which is the rule for how creators get paid. There are three models to pick from: per 1,000 verified views, per approved post, or a pool.